A person working with a keyboard layout that produces non-Latin letters has to decide which character to put after `ctrl+` when customizing Claude Code shortcuts. The answer is the Latin character, not the one that the layout types. With a Russian layout active, for example, the entry in `~/.claude/keybindings.json` is still spelled `ctrl+w`. Whether a keypress then matches that entry depends on the kind of layout and on what the terminal reports, but the spelling in the file stays Latin.